A product manager sees green highlights all over the score table for a Claude-powered translation feature and assumes every prompt edit was a win. The developer knows several of those gains are small enough to vanish on a rerun.

Claude Platform's eval workflow addresses this for custom hillclimb results pages, the pages beyond `report.html` that report on round-by-round tuning. Noise is stated in plain words: the interval, or the phrase "within noise", sits right beside the score it qualifies. Colour and bold are reserved for changes that clear noise. On the rebuilt translation page, a tiny gain appears in plain type with its interval or "within noise" next to it, and only the edits that moved the score beyond noise are highlighted. The manager can then take the emphasis at face value.